**Q: We've used Claude Enterprise for a year and are only now adding a customer-managed key. What happens to everything already stored?**

Anthropic's key continues to encrypt it. Customer-managed encryption keys (CMEK) don't cover data written before your key takes effect, which happens up to a day after you add it.

Search indexes follow a related rule. Content indexed before your key takes effect remains under Anthropic's key until that content is updated or deleted, and revoking your key doesn't lock it. Chats and project files that are added or updated after the key takes effect are indexed under your key.